# Worked Example: Building a Content Slide the ppt-template-creator Way

This example follows the python-pptx code that `ppt-template-creator`, a skill in the financial-analysis plugin of Anthropic's `anthropics/financial-services` repository, places in the SKILL.md files it generates from PowerPoint templates. Bracketed names are blanks filled from the template analysis, and the slide wording, including the revenue figure, is sample text only.

The template is opened and emptied first, as the "Delete slides first" rule requires that existing slides always be cleared before new ones are added.

```python
from pptx import Presentation

prs = Presentation("path/to/skill/assets/template.pptx")

while len(prs.slides) > 0:
    rId = prs.slides._sldIdLst[0].rId
    prs.part.drop_rel(rId)
    del prs.slides._sldIdLst[0]

slide = prs.slides.add_slide(prs.slide_layouts[[CONTENT_IDX]])
for shape in slide.shapes:
    if hasattr(shape, 'placeholder_format'):
        ph_type = shape.placeholder_format.type
        idx = shape.placeholder_format.idx
        if ph_type == 1:
            shape.text = "Executive Summary"
        elif idx == [BODY_IDX]:
            tf = shape.text_frame
            for para in tf.paragraphs:
                para.clear()
            content = [
                ("Key Findings", 0),
                ("Revenue grew 40% YoY to $50M", 1),
                ("Expanded to 3 new markets", 1),
                ("Recommendation", 0),
                ("Proceed with strategic initiative", 1),
            ]
            tf.paragraphs[0].text = content[0][0]
            tf.paragraphs[0].level = content[0][1]
            for text, level in content[1:]:
                p = tf.add_paragraph()
                p.text = text
                p.level = level
```

The title placeholder is recognized by its type, `ph_type == 1`, while the body is recognized by its `idx`. In the `content` list, each `(text, level)` tuple carries 0 for a section header or 1 for a bullet, so one text frame holds two headers and three bullets. After `para.clear()` empties the existing paragraphs, "Key Findings" is written into `tf.paragraphs[0]`, and the other four items are each appended with `tf.add_paragraph()` and given their own `text` and `level`.

Once the SKILL.md is written, Step 6 of the workflow, "Create Example Output", has Claude generate a sample presentation to validate that the new skill works. That sample is saved alongside the skill for reference.